Ideas for next quarter reach Sunita, a head of customer success, in scraps: a remark from sales one week, a complaint theme the next. She saves them in a notes file, loses track of half, and faces a blank planning document at the end of the month.

The capture-channel pattern in Claude Tag suits planning inputs that arrive over time instead of in one sitting. Sunita keeps one Slack channel for the purpose and forwards messages and ideas to it as she finds them. When the planning doc is due, she asks for a synthesis:

```text
@Claude go through everything posted in this channel this month and synthesize it into an outline for the planning doc.
```

Claude reads what was posted and returns the outline in the thread. No connection is needed, since this works on Slack content alone.